**Changes that skip both the rebuild and the CDK deploy**

Two kinds of change take effect with no image rebuild and no CDK deploy. For new environment variable defaults in the `Makefile`, running `make update-runtime-env` is the step to use. For edited workflow files under `.github/workflows/`, GitHub Actions reads them from `main`. Both exceptions appear in the table titled "What requires an image rebuild" in CLAUDE.md of `riv2025-long-horizon-coding-agent-demo`, which Anthropic built for the AWS re:Invent 2025 demo and no longer maintains.